**Connecting external tools to a Claude Code plugin**

External tools are integrated into a Claude Code plugin through the Model Context Protocol. The configuration is a JSON object in which the key is the server's name and the value holds its `type` and `url`, as in this placeholder template from Anthropic's example-plugin README in claude-plugins-official:

```json
{
  "server-name": {
    "type": "http",
    "url": "https://mcp.example.com/api"
  }
}
```

The plugin stores this configuration in a file called `.mcp.json`.